Dmitri runs a tutoring service with one pool of agent memory per course, and the number keeps growing. For a quick test of a new Terraform module he needs only a handful of them, not the whole collection.

The `anthropic_beta_memory_stores` data source in the Anthropic Terraform provider (public beta) lists memory stores, and its optional `max_items` argument, a Number, sets the maximum number of items to fetch:

```hcl
data "anthropic_beta_memory_stores" "sample" {
  max_items = 5
}
```

This block fetches at most five stores into `items`. One value needs care: 0 does not mean "fetch nothing". When `max_items` is 0, or when it is left unset, all items are fetched. Once his test passes, Dmitri can delete the line or set it to 0 to get the full list.